**Where built-in tools come from when you host the sandbox**

Bash and file operations for a self-hosted Claude Managed Agents (beta) session execute on your infrastructure, so the worker process you run has to provide the built-in tools. Three sources exist: the `ant` CLI brings a fixed set, `EnvironmentWorker` in the SDK has a default set, and `beta_agent_toolset(env)` also supplies them. When Anthropic runs the container in a `cloud` environment, the built-in tools arrive via `agent_toolset_20260401`.